**Reaching files, GitHub or Slack without writing the tools yourself (Claude Agent SDK)**

A developer who wants Claude to work with the filesystem, GitHub or Slack from a Claude Agent SDK application does not have to write those tools by hand. One route is to define custom tools, which are your own functions that Claude calls, and host them in the SDK's in-process MCP server. The other route skips that building step: the application connects to an external MCP server, for example a filesystem server, a GitHub server or a Slack server.